**Calling Get Service Account Workspace Member with curl**

Get Service Account Workspace Member, a beta organization endpoint of the Claude API, can be called from the shell with curl to fetch a service account's membership in a workspace:

```bash
curl https://api.anthropic.com/v1/organizations/workspaces/$WORKSPACE_ID/service_accounts/$SERVICE_ACCOUNT_ID \
    -H 'anthropic-version: 2026-10-21' \
    -H "Authorization: Bearer $ANTHROPIC_API_KEY"
```

Despite the variable name `$ANTHROPIC_API_KEY`, the bearer value has to be an OAuth access token with the `org:admin` scope. Admin API keys are not accepted, so set the variable to a token from `ant auth login --scope org:admin` or a workload identity federation rule.